**Q: Middleware in the Anthropic PHP SDK only gets two arguments, request and `$next`, right? So position three is free for my own use?**

Position three is taken. On every call, the SDK passes middleware a third argument: the request's `Anthropic\RequestOptions`, which merges the client's options with those of the individual call. A callable that uses its third parameter for another purpose must be rewritten, because the SDK will fill it regardless.

When you want to read an option such as `fallbackState`, declare the parameter as optional:

```php
use Anthropic\RequestOptions;
use Psr\Http\Message\RequestInterface;
use Psr\Http\Message\ResponseInterface;

$middleware = function (RequestInterface $request, \Closure $next, ?RequestOptions $options = null): ResponseInterface {
    // read from $options; do not change it
    return $next($request);
};
```

Treat the object as read-only, since every middleware and every retry of the request shares it.